**`"anthropic"` in `allowedProviders`**

`"anthropic"` is a value for the `allowedProviders` list in Claude Code's `managed-settings.json`. In a Claude apps gateway deployment where that list is set and Claude Desktop is signed in to claude.ai, adding it keeps Cowork working.

```json
"allowedProviders": ["gateway", "anthropic"]
```

The value has a side effect: it also permits Claude Code sessions that connect directly to Anthropic, so the list no longer limits Claude Code to the gateway alone. The `"gateway"` restriction itself requires Claude Code v2.1.285 or later.